A `resources` entry of type `"file"` tells `client.beta.sessions.create`, the Python SDK's beta call for starting a Claude Managed Agents session, which uploaded file to expose and where. It has three keys: `type`, `file_id` (the `id` returned by `client.beta.files.upload`) and `mount_path` (the file's location inside the session). The list is passed together with `agent`, `environment_id` and `async_tools`.

```python
session = client.beta.sessions.create(
    agent={"type": "agent", "id": agent.id, "version": agent.version},
    environment_id=environment.id,
    async_tools={"type": "enabled"},
    resources=[{"type": "file", "file_id": file.id, "mount_path": "/data.csv"}],
)
```